`stop_reason: "schema_enforcement_failed"` reports that Claude Opus 5.6 or Claude Sonnet 5.6 produced output that never matched the schema it was given. The response arrives with HTTP status 200, so code that checks only the status won't notice the failure. Amazon Bedrock handles the case differently and returns a 400 for it.

```json
{"stop_reason": "schema_enforcement_failed"}
```